**Q: I'm a product manager, not an engineer. Everyone here keeps talking about agentic coding tools, and I'm wondering whether there's anything in them for me or for our designers.**

There is, according to Anthropic's article "How to scale agentic coding across your engineering organization," which calls this use broader technical participation. Product managers can explore codebase constraints while writing requirements, and designers can create working prototypes from mockups. Anthropic is specific about the boundary: this kind of use doesn't replace engineering work. What it enables is more informed collaboration across functions. Agentic coding tools are those that understand broader context and handle multi-step tasks; Claude Code, Anthropic's tool of this kind, understands a codebase, edits files and runs commands.